**I force-moved one of my plugin's release tags to a different commit after fixing a bug. Will Claude Code keep serving the old cached files because the version number is the same?**

It won't. If you force-move a release tag, such as `secrets-vault--v2.1.0`, to another commit, the next Claude Code install fetches the content of the commit the tag now points to rather than reusing a stale cached copy. To check the result, run `claude plugin list` after installing: a dependency resolved from a tag shows its version with a 12-character commit suffix, in the form `2.1.0-8713c5b11005`.